**`403 Forbidden` or `AccessDenied` on every request**

`403 Forbidden` or `AccessDenied`, returned on every request from Claude Code to Claude Platform on AWS (the Anthropic-operated Claude API with AWS authentication), likely points to missing permissions. The IAM principal that Claude Code resolved probably isn't allowed to invoke the Anthropic service in your workspace. Inspect the role attached to your AWS profile, or to the runner that started Claude Code. That role needs the `aws-external-anthropic` actions, plus the AWS STS actions that API calls also require.